**Q: Which create tools does the Bonsai plugin for Claude expose? Exact names, please.**

Bonsai's page in the Claude marketplace lists 13 tools whose names begin with `create_`:

```
create_comment
create_company
create_contact
create_deal
create_doc
create_invoice
create_invoice_item
create_note
create_note_link
create_project
create_project_budget
create_task
create_time_entry
```

Bonsai is a CRM (customer relationship management) and business tool for freelancers, solopreneurs and consultants. The names show separate tools for an invoice and an invoice item (`create_invoice`, `create_invoice_item`), for a project and a project budget (`create_project`, `create_project_budget`), and for a note and a note link (`create_note`, `create_note_link`).